Priya, a data analyst at a retailer, hears a friend at another company describe something useful that they do with Claude at work. She looks for the same capability in her own company account, cannot find it, and suspects that something is broken.

One possible explanation is a decision by her employer. Priya's account belongs to a Claude for Work plan, meaning a Team or Enterprise plan held by an organization. On these plans, the organization determines which Claude services and features a member can access, and it may choose to limit certain functionality.

Two people at different companies can therefore have different features available, depending on what each organization allows. What Priya can use in her Work account is her company's choice, so her question belongs with her employer.